# Exercise: read an async conversation on the Claude Messages API

Async tools let an application report that a slow custom tool is still working and send its output afterward. The outline below shows a conversation with `claude-haiku-5-5`, in which the slow tool starts a report job on another system.

```text
1. user       asks for the quarterly report
2. assistant  tool_use: report job
3. user       tool_result, status: "running"
4. assistant  tells the user that the job has started
5. user       asks which regions the report covers
6. assistant  answers the question
7. user       tool_result for the job, status: "running"
8. assistant  passes on the news
9. user       tool_result for the job, without status: "running"
```

**Questions**

a. Which message holds the first result?
b. Which results are late?
c. Is there a progress update?
d. When does the call stop running?
e. What else could Claude have done between messages 3 and 9?

**Answers**

a. Message 3. The first result is the one in the `user` message directly after the call. Because it is a running result, meaning a `tool_result` block with `status: "running"`, the call is an async call.

b. Messages 7 and 9. Any later result for the same call is a late result.

c. Yes, message 7. It is late and it is a running result, and that combination defines a progress update. It leaves the call open.

d. At message 9. A `tool_result` block that isn't a running result is a final result, and the call counts as running until that final result is in `messages`.

e. Besides describing what was happening and answering the user's next message, Claude could have called the application's other tools.